**My `-p` hill-climb ended with no eval results. Where did they go?**

*Interactively, `/claude-api hillclimb` backgrounds the eval and it works, so I did the same in a one-shot headless run.*

Most likely the eval was cut off. Background work is stopped when a one-shot `-p` run ends, so a runner launched in the background can be killed before it finishes. In that mode, run the eval in the foreground. Headless runs have no conversation to keep free, so nothing is lost by waiting.

Headless doesn't always mean foreground, though. An SDK session that stays open should launch the eval as an interactive session does: one `Bash` call with `run_in_background: true` and a `timeout` that covers the run.